Picsart Media Studio is a Claude plugin whose listed uses include previewing and exporting. The example prompt on its marketplace listing, under "Preview and Export," is "Show me a few frames, then render it as an MP4 and a GIF." In that request the preview of a few frames comes first, and rendering in the two formats follows.